A Zoom meeting's passcode can be found in two places, the details of the Zoom invite and the Meetings API. For an iOS app built on the Zoom Meeting SDK, supplying the passcode is a conditional requirement and not a constant one. The partner-built Zoom plugin, published in Anthropic's GitHub repository anthropics/knowledge-work-plugins, names the environment variable for this passcode `ZOOM_MEETING_PASSWORD` in its iOS reference.